A member of a Claude Enterprise organization who needs more spending room asks for it inside claude.ai by clicking **Request more usage**. The click files an item that waits for an admin to act on it. Admin tooling can then fetch that item and approve or deny it through the Spend Limits API, but the API cannot file one itself. In API terms, the item is a spend limit increase request, and its status while it waits is `pending`.